A sidecar now fetches identity tokens for a car-wash chain's review responder, and since then the Claude API has rejected the service. The Claude Console's **Authentication events** tab gives the reason `match_subject_prefix`.

The responder uses Workload Identity Federation with Idira Secure Workload Access. Its token, a JWT-SVID, names the holder in the `sub` claim as a SPIFFE ID, and that value should be the ID that the federation rule matches through `subject_prefix`. The sidecar is spiffe-helper, which keeps a current JWT-SVID in a file, and its SPIFFE ID can differ from the application's.

The developer decodes the token where the workload runs and reads `sub`. If it is the SPIFFE ID of the workload or of its spiffe-helper, updating `subject_prefix` to match it fixes the failure. That fix applies only when `sub` is one of those two IDs.